Upgrading the executor model in an advisor tool setup can leave an outdated advisor model behind. If the executor becomes Claude Fable 5.2 while the advisor still names `claude-fable-5-1` or an Opus model, the pairing is not accepted. The advisor must be changed to one of the two IDs that a Claude Fable 5.2 executor allows, which are `claude-mythos-5-2` (verified organizations only) and `claude-fable-5-2`.